**Hard cap and soft ceiling: two limits on loading Agent Skills in the Claude API**

Agent Skills are instruction directories, each containing a `SKILL.md` file, that Claude selects among when handling a request. Two separate limits govern how many an application should load, and they are easy to confuse.

| | Request cap | Recall ceiling |
| --- | --- | --- |
| Nature | Fixed maximum | General guideline |
| Value | 20 Skills per API request | Found by measurement |
| Cause | What a request supports | Skill names and descriptions competing for attention in the system prompt |
| Response | Consolidate or route | Stop adding Skills |

**The cap.** A request supports at most 20 Skills. When a role requires more, there are two options to consider: merge narrow Skills into broader ones, or send each type of task to its own Skill set.

**The ceiling.** Staying within 20 does not establish that selection is reliable. With too many Skills active, Claude might fail to pick the right one or miss relevant ones entirely. The way to find the ceiling is to track recall accuracy with the evaluation suite while the set grows and to halt where performance degrades.

**Neither limit is a reason to start broad.** Teams are encouraged to begin with narrow, workflow-specific Skills such as `querying-pipeline-data` or `updating-crm-records`, and to group related ones into role-based bundles as organizational patterns emerge. Planning supports this: it identifies repetitive, error-prone, or knowledge-heavy workflows, maps them to roles, and settles which deserve a Skill. Any later merge waits until the consolidated Skill's evaluations show performance equivalent to the Skills being replaced.